**Questions and answers: new data fields in Claude Code 2.1.359**

These answers cover data that Claude Code began reporting to scripts, hooks and usage metrics in version 2.1.359 (January 5, 2027).

*Can a script tell that the model changed partway through a run?*
Yes. Run:

```bash
claude -p --output-format json
```

The release added `model_fallbacks` to this output. When the main conversation switches models after an error or a flagged message, the field gives both models along with the reason.

*How does a hook learn which folder the session works from?*
Hook input gained `session_root_dir`. It holds the session's working folder, a git worktree for instance, and it stays put when a shell command runs `cd`.

*What is `resolved_paths`?*
It lists the paths that symbolic links lead through. A hook receives it under the `bindResolvedPaths` option, which the release added for `PreToolUse` hooks of the command and HTTP types.

*Does `bindResolvedPaths` only inform the hook?*
No, it also limits the call: the file tool call opens only the paths in `resolved_paths`.

*Did usage metrics start carrying API keys?*
They started carrying a count, never the keys themselves. The count says how many API keys and private keys of each kind are in prompts and in what Claude reads. It was added to learn how keys could be hidden from Claude without breaking your work, and `DISABLE_TELEMETRY=1` opts out.